**Someone pasted a big block of text as an attachment in claude.ai. Where does it end up?**

*Still learning the Compliance API. I expected only uploaded documents to count as files, so I'm not sure where to look.*

Check the message's `files` array. In the Get chat messages response, available to Claude Enterprise organizations, `files` holds both the files and the text attachments a user attached to the message: PDFs, images, spreadsheets, documents and pasted text are all examples. They appear as claude.ai stored them.

Typically you find `files` on user messages, but read it on assistant messages as well. There, `files` can include files that Claude gave the user from a session in the cloud. The array can also be `null`, so handle that case before looping.